A Console Admin who wants the organization's Claude users to sign in again after a fixed period will find the control on the Security page, inside the Policies section. Turning it on takes a click on "Enable," a duration chosen from the dropdown, and a second click on "Enable" to confirm. The entry to look for among the policies is Shortened session length.